# Runbook: replacing a running cma-dispatcher with a new build

This procedure applies to `cma-dispatcher` on the claim path (`sandbox_claim`), where each Claude Managed Agents session gets its Kubernetes sandbox through a SandboxClaim.

**Produce the binary.** The Go build and tests run in the `sandboxes` directory of the anthropic-cli repository.

```sh
cd sandboxes
go build -o bin/cma-dispatcher ./dispatcher/cmd/cma-dispatcher
go test ./...
bin/cma-dispatcher -version
```

Write down the version printed by the last command, which works without a cluster or an environment key.

**Verify the install.** Run `cma-dispatcher preflight`, which uses your kubeconfig. A non-zero exit comes with one sentence for each failed check.

**Confirm the new process.** After the restart, compare the first log line of `serve` with the version you noted. They should match, since both report the same version.

**Expect these changes in the namespace.** Before it starts polling, the new process lists each SandboxClaim labeled `anthropic.com/session-id` and handles it as follows.

| What the dispatcher finds | What it does |
|---|---|
| The API reports the session terminated or missing | Deletes the claim |
| The last recorded handoff's pod has an exited worker | Suspends the sandbox |
| The last recorded handoff's pod is still running its worker | Watches the pod |
| The pod is gone, has not started its worker, or is a different pod | Watches the claim as awaiting the session's next pod |
| No handoff was recorded, so the work item was never collected | Watches the claim as awaiting the session's next pod |

Deleted claims and newly suspended sandboxes just after a restart are therefore normal results of this pass, which runs a single time per process and retries its reads.